The Claude Code ROI guide in Anthropic's claude-code-monitoring-guide repository gives pseudocode for deciding whether to move from pay-as-you-go billing to subscriptions. It totals the last 30 days of cost, counts active users, prices three tiers at the guide's per-user monthly figures (Claude Pro $20 with 1x capacity, Claude Max 5x $100, Claude Max 20x $200), and subtracts the recommended tier's cost from current spend.

```
currentMonthlyCost = sum(claude_code.cost.usage) over last_30d
activeUsers = count(distinct user.account_uuid) where claude_code.session.count > 0
proTierCost = activeUsers * 20
maxTier5xCost = activeUsers * 100
maxTier20xCost = activeUsers * 200
subscriptionSavings = currentMonthlyCost - recommendedTierCost
```